Keeping each user to their own data is handled, by the listing's account, through OAuth: whatever Claude reads or does through the connector is scoped to that user's account, so nobody sees anyone else's records. This is the access model that the Claude marketplace listing describes for the connector to LetsBot, a platform for managing WhatsApp Business.